**New to Claude Code. I see several settings files. Which one should a hook go in if I want it just for me, for my team, or for the whole company?**

The place where you add a hook determines its scope:

| Location | Scope | Shareable |
| :- | :- | :- |
| `~/.claude/settings.json` | All your projects | No, local to your machine |
| `.claude/settings.json` | One project | Yes, can be committed to the repo |
| `.claude/settings.local.json` | One project | No, gitignored when Claude Code saves a setting to it |
| Managed policy settings | Organization-wide | Yes, admin-controlled |

A hook that teammates should share belongs in `.claude/settings.json`. A personal hook for one project goes in `.claude/settings.local.json`, and one for everything you work on goes in `~/.claude/settings.json`.